Priya administers Claude Desktop on 3P, the third-party deployment, for a university department. She approved a whole domain for plugins with one wildcard pattern in `allowedPluginMcpServers`, but one retired host in that domain should stay off limits. Rewriting the wildcard as dozens of single hosts looks tedious.

A second managed-configuration key carves out the exception. `deniedPluginMcpServers`, an object array available since version 2.16120.0, lists URL patterns of remote MCP servers that plugins cannot connect, even if the allowed list allows them:

```json
{
  "allowedPluginMcpServers": [{"serverUrl": "https://*.example.com/*"}],
  "deniedPluginMcpServers": [{"serverUrl": "https://legacy.example.com/*"}]
}
```

The block does not affect `managedMcpServers` or servers from the device's org-plugins directory. An entry also matches only an address, so the same server under another host name or IP is not matched. Claude Code managed settings usually win without `parentSettingsBehavior: merge`.